Sofia, a QA engineer, wants a helper that writes new tests resembling the ones her team already has. Her worry is that it will start writing before looking at anything.

The generation agent template in `system-prompt-design.md`, a reference in Anthropic's plugin-dev toolkit for Claude Code plugins, puts the writing fourth of six steps. It begins with the role:

```markdown
You are an expert [domain] engineer specializing in creating high-quality [output type].
```

The process starts with Understand Requirements, analyzing what needs to be created. Gather Context comes next, reading existing code, docs or tests for patterns. Design Structure plans the architecture, organization or flow. Only then does Generate Content create the output, following the listed conventions and best practices. Validate verifies correctness or completeness, and Document adds comments or explanations as needed.

Sofia sets the output type to tests and lists her team's conventions under Generate Content.